Diagnosing a failed 3D print takes a strong model, but once the cause is found, a print-farm's troubleshooting agent could finish on a cheaper one. The developer swaps models the moment the diagnosis lands and sees cache reads vanish.

Prompt caches on the Claude API are per-model, so switching mid-conversation leaves the new model with nothing cached. Changing top-level `effort` between requests should likewise be treated as starting the cache over.

When either change is wanted anyway, schedule it where the cache is already going to break. One such place is between conversations: finish this print's thread on the original model and open the next on the new one. The other is around a compaction, when the history is condensed. Make the change on the first request after the compaction, not on the request that triggers it.